Gaps in a per-minute, hourly or daily report from Claude's beta Usage and Cost Analytics API are expected. The API emits nothing for a period without usage or cost, and a recent period may be missing only because its data is still on the way. The periods are UTC buckets whose edges appear in each row's `starting_at` and `ending_at`. Their size comes from the optional `time_bucket_width` setting (`1m`, `1h`, or `1d`), shown here in the Python SDK:

```python
rows = client.beta.organization.analytics.usage.list(
    starting_at="2026-09-01T00:00:00Z",
    ending_at="2026-09-08T00:00:00Z",
    time_bucket_width="1d",
    group_by=["model"],
)
```